Every time Priya opens a new chat about her doctoral thesis, she types the same paragraphs about her topic, her methods and what her committee decided. She also can't recall when she settled on her chapter order.

Two features of the Jetpost plugin for Claude address these problems. The first is what its listing calls shared AI memory: decisions, plans and research kept in one place that any AI assistant can read. The listing says this is how users "stop re-explaining your project in every new chat." Priya can store a decision with a request like the listing's example, "Save what we decided today so I can pick it up in ChatGPT." The second feature is search. Jetpost users can find past notes, decisions and conversations across their workspace, which is where she would look for the chapter decision.